A DevOps engineer serves Claude Desktop's configuration as nested JSON from a bootstrap URL. After the fleet updates in early September 2026, her relaunch enforcement time seems to be ignored, although she has not touched the file.

The cause is a breaking change in Claude Desktop v1.46388.1 (2026-09-04). In the nested served format, `relaunchEnforcementHours` moved from `bootstrap.relaunchEnforcementHours` to `lifecycle.relaunchEnforcementHours`. That release no longer read the old path, so her value went unused. The fix is to move the value under `lifecycle`, replacing the placeholder with her number of hours:

```json
{
  "lifecycle": {
    "relaunchEnforcementHours": "<integer>"
  }
}
```

The mismatch runs in both directions: releases earlier than v1.46388.1 do not read the new path. Only the nested path changed. The MDM / flat key name, `relaunchEnforcementHours`, stayed the same.